**Total beginner here. My test prompt to a Claude model got a normal reply after I set Bedrock retention to `none`. Is that a pass?**

Yes, for that model. In zero data retention (ZDR) setup on Amazon Bedrock, the mode `none` blocks any model that would store requests or responses. If Amazon Bedrock answers your test request with that mode in place, your account can use the model with ZDR.

This test is for models that the allowed-modes check on `bedrock-mantle` didn't find, so send one request to each of them. A failure looks like a `ValidationException` about the retention mode, in which case you set the earlier mode again and contact your Anthropic account team. A passing test doesn't finish the setup, since the account team still has to confirm that ZDR is on.